**Q: In Python, I stream a Claude Managed Agents session until it goes idle, then archive it on the very next line, and sometimes I get a 400. What should my cleanup look like?**

You're hitting a race. Even after the stream yields `session.status_idle`, the `status` field on the server-side session record can briefly still read `running`, and archiving at that moment returns a 400. Wait first, then archive:

```python
from utilities import wait_for_idle_status

wait_for_idle_status(client, session.id)
client.beta.sessions.archive(session.id)
client.beta.environments.archive(env.id)
client.beta.agents.archive(agent.id)
```

`wait_for_idle_status` is a helper from the Claude Cookbook's `utilities.py`. It polls `sessions.retrieve` until the status field settles. After that, the cleanup archives the session, the environment, and the agent in that order. Any code that streams and then archives right away needs this wait.